**We're still on Claude Haiku 4.5 through Amazon Bedrock. Can I use the adaptive thinking setting there?**

No. The Claude 4.5 models (Claude Haiku 4.5, Claude Sonnet 4.5 and Claude Opus 4.5) and earlier models do not support adaptive thinking, the mode in which Claude chooses its own amount of reasoning. On them, you enable extended thinking with a manual token budget. In Python:

```python
additional_model_fields["thinking"] = {
    "type": "enabled",
    "budget_tokens": thinking_budget
}
```

Here `thinking_budget` is the number of tokens Claude can spend on reasoning, at least 1024. Plan to change this when you upgrade: Claude Opus 4.7 and later models, including Claude Opus 5 and Claude Sonnet 5, reject this configuration with a 400 error.